**Webhook endpoint won't enable in Zoom Marketplace**

A developer who can't switch on a webhook endpoint in Zoom Marketplace because validation fails should look at what the endpoint sends back during URL validation. Both `plainToken` and `encryptedToken` need to be returned. The Common Issues guide in the partner-built Zoom plugin for Claude, from Anthropic's knowledge-work-plugins repository, covers this under "URL Validation Fails" and says the fix is to implement the `endpoint.url_validation` response correctly.